# Code review: packaging our review setup as a Claude Code plugin

**Change under review.** The pull request collects the team's Claude Code setup into a plugin named `my-plugin`, a directory that Claude Code installs as one unit.

```
.claude-plugin/plugin.json
skills/review/SKILL.md
agents/reviewer.md
hooks/hooks.json
.mcp.json
```

**On the approach: approved.** We have four components that belong together, and we want to share them, install them in many projects, and publish versioned releases. Those are the reasons to make a plugin. If we list it in a marketplace, the catalog plugins are installed from, teammates get the setup with one command and receive updates from that marketplace.

**On `skills/review/SKILL.md`.** Tell teammates the command is `/my-plugin:review`, with the plugin name that `.claude-plugin/plugin.json` sets. Claude also loads a skill's instructions when they are relevant, so the command is not the only way it gets used.

**On `agents/reviewer.md`.** No concerns. This is a subagent definition that Claude can delegate to.

**On `hooks/hooks.json` and `.mcp.json`: needs a closer read.** Hooks are commands Claude Code runs at lifecycle points such as after every edit, and they fire whenever their events happen. The MCP server, which gives Claude tools, runs alongside each session where the plugin is enabled. Both run as the person who has the plugin enabled, with that person's permissions. Teammates should review what these files run before they install.

**Requested addition.** Add a line to the README about pausing the plugin. Nobody has to uninstall it to stop it: `/plugin` in a session or `claude plugin disable` in the shell disables it.